To let Claude request shell commands from a Python, TypeScript, Ruby or cURL integration with the Claude API, a developer adds a plain object with two fields to the request's tools. No typed class is needed in those four environments. The `name` field is `bash` and the `type` field carries the dated identifier `bash_20250124`, which together give `{"type": "bash_20250124", "name": "bash"}`, the declaration of the Anthropic-defined bash tool.